A university lecturer preparing process diagrams for a course finds a diagram plugin in the Claude marketplace. She assumes that anything listed there comes with Anthropic's assurance that it works, and she asks a colleague whether that is so.

The Mermaid Chart listing she found answers the question with a warning: "Only use plugins from developers you trust." It gives the reason in the next sentence: "Anthropic does not control which tools developers make available and cannot verify that they will work as intended or that they won't change."

So her assumption is wrong. The tools that Mermaid Chart lists, such as `display_mermaid` and `save_diagram`, are made available by the plugin's developer, and Anthropic cannot confirm that they will behave as intended or stay the same. Before she follows the "Add to Claude" link, the lecturer has to decide whether she trusts that developer.